Product blurbs for a loose-leaf tea shop are drafted by an agent and then scored automatically. The owner hopes the scoring step will open each grower's page to confirm harvest regions, so the developer keeps adding grower sites to the permitted list.

Those additions never reach the scorer. In an outcome-driven session on Claude Managed Agents (beta, header `managed-agents-2026-04-01`), the grader runs without `web_search` and `web_fetch`, whatever the web settings say. No value of `allowed_domains`, `blocked_domains`, `max_content_tokens` or `user_location` gives it web access.

These settings do govern the drafting agent's tools. Listing the growers in `allowed_domains` on its `web_search` and `web_fetch` entries limits that agent to those hosts and their subdomains. Any check against a live grower page has to be done by that agent, since the grader cannot make one.